A `400` on a request that is attributed to an end customer can come from a badly formed identifier. On Claude Models on Google Cloud (Google managed), that status is what you get back when the user profile ID is malformed. The value to inspect is the one sent in the `anthropic-user-profile-id` header, since this platform takes the ID from that header and not from the request body.